Nothing has crashed in a podcast-research assistant on Claude Sonnet 5.5, yet its developer suspects that rewriting old turns is spoiling Claude's earlier reasoning and wants evidence from ordinary traffic. Claude Sonnet 5.5 runs the preserved-thinking check, which tests whether each replayed `thinking` block still matches the `system` prompt, `tools` and messages that came before it. On this model a failing request does not always return a 400.

Sending the `thinking-binding-controls-2026-08-01` beta header alone, with no `prefix_mismatch_behavior` field, exposes those quiet failures. When such a request gets no error, the response carries one `thinking_mismatch_allowed` entry for each thinking block that failed the check. Four entries on a successful response mean four blocks failed. The field must stay off for this purpose, because setting it opts the request in to enforcement.